**I assumed each Plugins API endpoint had its own rate limit, so I planned to poll plugin versions as fast as that endpoint allows while other jobs run. Is that right?**

That assumption is wrong. The Get Plugin Version endpoint (`GET /v1/organizations/plugins/{plugin_id}/versions/{version}`) in the Claude Plugins API for Claude Enterprise is limited to 300 requests per minute, and that allowance is shared by all Plugins API `GET` requests and validation requests. Your polling and your other jobs' reads and validations draw from the same 300.

The limit is counted for the organization the key was created in. When the key has no organization of its own, it counts against the parent organization. Budget your polling so that all of those requests together stay within 300 per minute.